`WorkloadIdentityException` (C#), `OAuthException` (PHP), `UnexpectedStatusCodeException` (Java), `Anthropic::Credentials::WorkloadIdentityError` (Ruby) and `error` (Go) are the language-specific forms of `WorkloadIdentityError`, which the Anthropic SDKs use to report a failed Workload Identity Federation token exchange. Each one carries the HTTP status and the error details from the response body. The request ID is also available in every SDK except C# and PHP, and it appears on the error, in the exception's response headers, or in the error's message.